Approval code for Claude's browser toolset (beta, Anthropic's Python and TypeScript SDKs) learns the action, its input and the tab's address from the one argument passed to `confirm`. The address can be missing, so plan for a tab without a URL. TypeScript reads `member`, `input` and `tabURL` directly:

```typescript
import type { BetaConfirmContext } from "@anthropic-ai/sdk/helpers/beta/toolsets";

const page = ctx.tabURL; // undefined when the tab has no URL
```

Python uses `tab_url`, calls `context.input.to_dict()` on the input, and imports from `anthropic.tools.browser`. In either language the argument's type is `BetaConfirmContext`.